Some model substitutions leave a trace in the API response and some leave none, so an eval of a Claude app needs two defenses. For invisible fallbacks, aggregate usage is compared with the provider's usage or billing records, where those exist. For visible ones, the runner checks each response and fails the attempt loudly on any mismatch beyond documented alias-to-snapshot resolution. Scores from a rerouted or fallback model cannot support a valid comparison. In the `/claude-api build-eval` workflow, the per-response check is an assertion on the `model` field.